# Wildcard event names in Claude Code mods: questions and answers

A Claude Code mod registers hooks (event handlers) with `on`, which takes an event name, an optional filter called a matcher, and the handler. The event name may be a wildcard.

**What does `'*'` cover?** Most events, though not all of them. The telemetry events are excluded, and a hook for one of them uses that event's own name together with a `{ to: 'collector' }` filter.

**How do I catch every settings hook event?** Register on `'classic.*'`, as in `on('classic.*', hook)`.

**Does a wildcard hook see events from other mods?** It does when it has no matcher: `on('*', hook)` and `on('ui.*', hook)` both run for every mod. A wildcard that does have a matcher reaches other mods only if the matcher includes a `plugin` field.

**Why does that help with version differences?** Claude Code v2.1.323 changed how `plugin` works. On earlier versions, a hook with no `plugin` ran for every mod, while a hook with `{ plugin: '*' }` didn't run. To handle `ui.focus` or `ui.render` for every mod on both sides of that change, use `'ui.*'` with no matcher and read the event's name from `next.event`, passing along the events you don't want:

```javascript
on('ui.*', async ($, e, next) => {
  if (next.event !== 'ui.focus') return next(e)
  // handle focus here
  return next(e)
})
```

**Is the wildcard needed for the other control events?** No. On `ui.press`, `ui.input` and `ui.select`, the matcher `{ plugin: /./ }` matches every mod on both versions.